**If I choose "start fresh" during our Claude Enterprise domain claim, my old personal Claude account stays around on the side, right?**

It doesn't. A domain claim brings accounts on your company's email domain into the company's Claude Enterprise organization, and the original personal account is deactivated no matter what you do. That holds if you migrate your conversations and projects, if you start fresh, and if you let the 30-day window run out without choosing. Your choice only decides whether your new organization account begins with your existing conversations and projects or begins without them. Save whatever you rely on beforehand, and in particular export custom skills, because they don't transfer under either option.